**I went looking for `atoms.jsx` in my copy of the claude-api skill to tweak artifact display and can't find it. Bad install?**

Its absence is expected, because the report's frontend sources are not extracted with the claude-api skill. The prebuilt viewer for hill-climbing evals (`/claude-api hillclimb`, which improves a Claude app against a fixed eval) can still be extended when a flow needs something it doesn't cover. The route is to edit `ArtifactView` in `report/frontend/atoms.jsx` and then rebuild by running `frontend/scripts/build.sh`, which requires having those sources. Before that, check the built-in kinds: `image`, `svg`, `html`, `pdf`, `json` and `text` already render, and anything else shows as a download chip.